A municipal permits assistant built on the Claude Messages API has a custom `find_form_tools` tool, and its answers consist of `tool_reference` blocks. The lookup is slow, so the developer replies at once with `status: "running"` and a single block attached. The request fails with a 400 `invalid_request_error` containing ``a `tool_result` that holds a `tool_reference` block``.

Async tools let a call have a running result (`status: "running"`) and late results, which follow an earlier result of the same call. Neither kind may have a `tool_reference` block in its `content`, and being the only block doesn't make it acceptable. A call that returns these blocks accepts one result and no more.

The repair depends on where the blocks sit: in the call's first result, in a progress update, or in the late result that ends the call. The path at the start of most error messages shows the offending block.